Text, an image, audio, a link to a resource, and a resource with its contents embedded: these are the five kinds of content that the Model Context Protocol (MCP) groups under one type in schema version 2026-07-28. Their interfaces are `TextContent`, `ImageContent`, `AudioContent`, `ResourceLink` and `EmbeddedResource`. The union that covers all five is named `ContentBlock`, so code that handles a `ContentBlock` for this version has five cases to account for.